# Decision guide: where Claude's web search tool runs, and in which form

The web search tool has three versions. `web_search_20250305` is basic search. `web_search_20260209` adds dynamic filtering, in which Claude writes and runs code to filter results before they enter the context window; it is available with Claude 4.6 and later models and Claude Mythos Preview. `web_search_20260318` adds response inclusion control for agentic workflows.

| Platform | Messages API | Managed Agents |
| --- | --- | --- |
| Claude API | All models | All models |
| Claude Platform on AWS | All models | All models |
| Claude Models on Google Cloud (Anthropic managed) | All models | All models |
| Claude Models on Google Cloud (Google managed) | All models, `web_search_20250305` only | Not listed |
| Microsoft Foundry (hosted on Azure) | All models, `web_search_20250305` only | Not listed |
| Microsoft Foundry (hosted on Anthropic) | All models, no basic-only restriction listed | Not listed |

**You want search in Managed Agents.** Pick one of the first three platforms. Adding the agent toolset turns web search on by default. You can set domain lists and `user_location` on the toolset's `web_search` entry, but `max_uses`, `citations` and `cache_control` are unavailable there.

**You want dynamic filtering.** Rule out Google-managed Google Cloud and Azure-hosted Foundry, since both offer only the basic tool.

**Your organization operates under Legacy ZDR, EFS ZDR or HIPAA readiness.** Web search as a feature is eligible for zero data retention (ZDR), with restrictions on Covered Models, and for HIPAA readiness. Versions from `web_search_20260209` onward fall outside those three arrangements by default because they filter dynamically. Setting `"allowed_callers": ["direct"]` on the tool switches the filtering off.